**Q: I'm fairly new to this. An older C# sample I'm following uses `SkillCreateResponse` and `SkillListResponse` with the beta Skills client, but those types don't match what I get back. What should I use?**

The sample predates version 12.44.0 (2026-08-27) of the Anthropic C# SDK. That release replaced three response types with a single Skill object, `Anthropic.Models.Beta.Skills.BetaSkill`, returned by `client.Beta.Skills.Create()`, `Retrieve()` and `List()`. It took the place of `SkillCreateResponse`, `SkillRetrieveResponse` and `SkillListResponse`.

Skill versions were renamed as well. `BetaSkillVersion` and `BetaDeletedSkillVersion` replaced the `Version*Response` types.

If the sample also mentions `BetaSkill` in the beta Messages namespace, that was a different type, the container skill reference, which 12.44.0 renamed `BetaContainerSkill`.